`medium` effort is the starting point on Claude Sonnet 5.5 for agentic coding and multistep tool use when the task is well specified. Effort is the Messages API's `output_config.effort` setting, which controls token spending. Move up to `high` for harder or longer tasks. Agentic coding also calls for `max_tokens` at 128,000, the model's maximum, with the response streamed. The relevant request fields look like this:

```json
{
  "model": "claude-sonnet-5-5",
  "max_tokens": 128000,
  "output_config": {"effort": "medium"}
}
```